**MCP tunnels work with Anthropic-hosted sandboxes**

MCP tunnels are the Claude Managed Agents (beta) feature that governs how Anthropic gets to MCP servers inside your network. They are available to sessions that run in Anthropic's own cloud sandboxes, with no self-hosted environment involved. A typical target is a private MCP server placed in front of a database, or in front of an internal API behind your firewall. The agent's code keeps running in the cloud sandbox while the tunnel supplies the connection to that server.